**When I continue a stopped Claude turn with a resumption token, what am I allowed to tweak in the request body?**

With Resumable Messages (beta, header `resumption-2026-10-08`), the follow-up call is a resuming request. Besides the blocks you append and the token itself, it can change only these fields:

- `max_tokens`
- `stream`
- `server_timeout_minutes`
- `service_tier`
- `thread`
- `cache_control`, apart from the top-level value on a thread continue request
- the `thinking.block_binding` setting
- the authorization tokens in `mcp_servers`

So you can raise `max_tokens`, switch streaming on or off, or swap in a fresh MCP authorization token. Take care with `thinking.block_binding`: if changing it alters the blocks Claude sees and the token came from a `max_tokens` or server timeout stop, the request returns `resumption_request_changed`.